C#'s tool runner, the beta helper in the Claude API's C# SDK that executes tools on Claude's request, assembles each `tool_result` block internally. It has no hook for altering that block, so changing a result before it is appended is not currently supported. Adding `cache_control` for prompt caching is one such unsupported change. A tool does control its error content: when the tool body throws `BetaToolError`, the runner produces a `tool_result` with `is_error: true` and the content you supplied.

```csharp
throw new BetaToolError($"Weather service unavailable: {ex.Message}");
```